`scv.pl.velocity` draws velocity phase portraits for chosen genes in the veloVI reference of the scvi-tools skill in Anthropic's bio-research plugin. The same reference shows gene dynamics with scanpy's `sc.pl.scatter`, plotting each gene's expression against latent time (pseudotime from velocity), colored by cell type.

```python
genes = ["SOX2", "PAX6", "DCX", "NEUROD1"]

scv.pl.velocity(
    adata,
    var_names=genes,
    vkey="veloVI_velocity",
    colorbar=True
)

for gene in genes:
    fig, ax = plt.subplots(figsize=(6, 4))
    
    sc.pl.scatter(
        adata,
        x="veloVI_latent_time",
        y=gene,
        color="cell_type",
        ax=ax,
        show=False
    )
```